`GetAgent` is the IAM action for reading a Claude Managed Agents agent on Claude Platform on AWS, and it covers both `GET /v1/agents/{id}` and `GET /v1/agents/{id}/versions`. Four other `aws-external-anthropic` actions map to one route apiece: `CreateAgent` to `POST /v1/agents`, `ListAgents` to `GET /v1/agents`, `UpdateAgent` to `POST /v1/agents/{id}`, and `ArchiveAgent` to `POST /v1/agents/{id}/archive`. CloudTrail files all five under Data events.